A teacher whose curriculum is confirmed as Illustrative Mathematics might name a lesson, such as "Grade 6, Unit 2, Lesson 3", without uploading or linking it. The `k12-lesson-differentiation` skill calls this Scenario B3, and only that combination triggers a lesson lookup in the Learning Commons Knowledge Graph. A position goes into `ordinalName="Grade N, Unit N, Lesson N"` after abbreviations are expanded. A title goes into `lessonName` as content words, leaving out grade, unit and lesson numbers. Either parameter is passed with `author="Illustrative Mathematics"` to `find_curriculum_lessons`. Uploaded or linked lessons skip the step, since their content is already available.